# Migration note: replacing a hand-written HTTP client with a Claude client SDK

**Current state.** A service calls the Claude API over raw HTTP with a Developer API key scoped to the organization. It sets four headers by hand:

```http
Authorization: Bearer <token>
anthropic-workspace-id: wrkspc_01AbCdEfGhJkLmNpQrStUvWx
anthropic-version: 2026-10-21
content-type: application/json
```

**Why each header is there today**

- `Authorization` carries the credential, either an access token or a Developer API key. It is required unless `x-api-key` is set. The `x-api-key` header is an optional legacy fallback that accepts a Developer API key only, so access tokens don't belong in it.
- `anthropic-version` names the API version and is always required. The value `2026-10-21` is one example.
- `content-type` is always required, with the value `application/json`.
- `anthropic-workspace-id` identifies the workspace that the request runs in. This service needs it because its key is scoped to the organization.

**What can be deleted.** An official Anthropic client SDK sends the authentication, version and content-type headers on its own, so the code for those three goes away. The SDK also brings built-in retry logic and error handling, request timeouts, connection management, streaming support, and type-safe handling of requests and responses.

**What must stay.** The SDK does not take over `anthropic-workspace-id`. As long as the service uses a Developer API key scoped to the organization, it has to keep passing the workspace ID itself after the migration.